A Linux SSH host with no route to Anthropic's download site can still have Claude Desktop's remote server and Claude Code preinstalled. These are the two programs that Claude Desktop runs on the host during an SSH remote session. The administrator fetches both on another Linux machine and then copies them over. That machine must have `curl`, `gpg`, `zstd` and `jq` installed, and it is the only one in this procedure that needs access to `downloads.claude.ai`. Preinstalling works on Linux hosts only and takes effect through the `sshHostProgramsPreinstalled` key.